**Q: My MCP tool takes one string. Can I just declare its input as `{ "type": "string" }`?**

No. The `inputSchema` of a `Tool` in the Model Context Protocol (MCP) 2026-07-28 schema is a JSON Schema object that defines the tool's expected parameters, and its root must be `type: "object"`. The reason is that tool arguments are always JSON objects, even when there is only one value to pass. Wrap your string in a named property:

```json
"inputSchema": {
  "type": "object",
  "properties": {
    "location": {
      "type": "string",
      "description": "City name or zip code"
    }
  },
  "required": ["location"]
}
```

The caller then supplies an object with a `location` key rather than a bare string.